Samuel, who maintains tooling for a city library, needs to feed reading material to an agent at the start of each session. Some of it is PDF data, some was uploaded earlier, some is a short passage, and some lives on a website. He wants to know how each kind is supplied.

In the Anthropic Terraform provider, a `document` block inside a `user_message` initial event of `anthropic_beta_deployment` has a `source` with four forms. `base64` takes base64-encoded `data` plus a `media_type` MIME type such as "application/pdf". `file` takes the `file_id` of a previously uploaded file. `text` takes plain text in `data`. `url` takes the URL of the document to fetch. Each line below is a separate alternative:

```terraform
source = { base64 = { data = var.pdf_base64, media_type = "application/pdf" } }
source = { file = { file_id = var.file_id } }
source = { text = { data = "Branch hours change in June." } }
source = { url = { url = "https://example.com/catalog.pdf" } }
```